A long holiday weekend is starting when a developer at a construction-bid summarizer notices that access to the company's Cloud Storage bucket is broken. She assumes that the prompts and responses meant for it will queue up indefinitely and arrive once someone fixes it next week.

They won't wait that long. Her company serves Claude to contractors with Enterprise Frontier Safeguards (EFS), a beta feature that Google Cloud labels Preview, on Claude Models on Google Cloud (Google managed). EFS stores retained data in the platform's own bucket, and records that can't be written within 72 hours are lost.

Two actions are due right away: restore access to the bucket, and tell the Anthropic account team. There is also an earlier deadline, because the affected end customers' requests to the models that EFS covers are refused after a grace period of up to 24 hours.